**Giving Claude Code stack-specific procedures that load when relevant**

Different parts of a large codebase often use different stacks, and procedures for one part are noise in another. Claude Code handles this by letting each subdirectory carry its own procedures, which are pulled in on demand once Claude judges them relevant. To set this up, create a `.claude/skills/` folder inside whichever subdirectory needs it, such as `src/db/.claude/skills/`. The procedures stored there are per-directory skills, and any subdirectory may have them.